A drift checker at a pharmacy-software company compares intended settings with live ones each night. Its author wants a new rule: the "Support leads" team in Claude Enterprise (claude.ai) should carry a particular company-defined access level, and the checker should repair any mismatch.

Detection is possible through the Admin API. Reading a group also shows the custom roles attached to it, across all groups or for a single one:

```
GET /v1/organizations/rbac_groups
GET /v1/organizations/rbac_groups/{rbac_group_id}
```

An Enterprise Admin API key with `read:rbac_groups`, or with the read-only `read:org_audit` scope, can make both calls.

Automatic repair is not possible. The API reads the attachments between groups and custom roles but cannot change them. They are managed in claude.ai organization settings at https://claude.ai/admin-settings. The checker's rule should therefore end by alerting an administrator with that link and the name of the group that differs.